After a retailer's finance team merged two cost centers under a new code, Kwame, the company's Claude Owner, checks what a regional manager is allowed to report on. One of the values he assigned her has vanished, though he never deselected it.

Nothing is broken. In Claude Enterprise, delegated access to smart reports lets a non-admin report on Claude usage within a scope made of groups, departments, or cost centers. When a group is deleted, or a department or cost center value no longer exists, it disappears from the delegate's row in **Manage access** and from the delegate's selections.

To give her the merged code, Kwame goes to **Analytics > Smart reports**, clicks **Manage access**, opens her row, and chooses the new value. Departments and cost centers are offered only if the identity provider provisions members through SCIM with those attributes.